**Keys for Claude Code's suggestion menu**

When Claude Code shows autocomplete suggestions, Up and Down step through the list, Tab takes a suggestion, and Escape closes the menu. Those defaults map to named actions that can be rebound: Up runs `autocomplete:previous`, Down runs `autocomplete:next`, Tab runs `autocomplete:accept`, and Escape runs `autocomplete:dismiss`. To change any of them, edit `~/.claude/keybindings.json` and add a binding block whose `context` is `Autocomplete`.